**The Android Skill in the Zoom Plugin**

Anthropic's `knowledge-work-plugins` GitHub repository contains a partner-built Zoom plugin, a Claude plugin for planning, building, and debugging Zoom integrations. Its Android video skill is named `zoom-video-sdk-android` and lives at `partner-built/zoom-plugin/skills/video-sdk/android/SKILL.md`. The skill covers the Zoom Video SDK for Android native apps, and it is intended for developers building Android apps that host custom real-time video sessions.

The skill declares its scope and activation in a block of metadata, called frontmatter, at the top of `SKILL.md`:

```yaml
name: zoom-video-sdk-android
description: |
  Zoom Video SDK for Android native apps. Use when building custom Android video experiences
  with full UI control, session tokens, raw media options, and event-driven participant state.
user-invocable: false
triggers:
  - "video sdk android"
  - "zoom video android"
  - "android custom video"
  - "android video session"
```

Four capabilities make up the described use case. The first is full control of the user interface. The others are session tokens, raw media options, and participant state that is driven by events.

The remaining two fields set whether a user can invoke the skill and which phrases serve as its triggers. `user-invocable` is set to `false`, and `triggers` holds four phrases. Every phrase contains both the word "android" and the word "video". One of the four, "zoom video android", also names Zoom, and one, "video sdk android", names the SDK.